The `message_delta` event is where a Claude API stream reports usage information. It belongs to the message as a whole, unlike `content_block_delta`, which carries incremental content for a single block. Code that tracks token usage on streamed requests reads this event, which also contains the `stop_reason`. Its JSON payload looks like this for a reply of 12 output tokens:

```
{"type":"message_delta","delta":{"stop_reason":"end_turn"},"usage":{"output_tokens":12}}
```